Lena's firmware group uses a local helper program that gives Claude hardware-lookup tools. It starts slowly, so the tools are often missing for the opening request. The helper is a stdio MCP server (a Model Context Protocol server using the stdio transport), and the sessions run in a Claude Code self-hosted environment, which is in public beta for Team and Enterprise plans.

Once the message arrives, the first turn waits up to 2 seconds for stdio servers that are still connecting, and the first reply is slower during that wait. Lena can change its length by setting `CLAUDE_CODE_MCP_STARTUP_WAIT_MS` in the environment of the runner, the process that runs sessions on her infrastructure. The variable needs Claude Code v2.1.274 or later. It alters only the duration; which servers the wait covers stays the same.